Zoom OAuth error 4735 has the message "The owner of the token does not exist." The OAuth error reference in the Zoom plugin for Claude explains that the token's user ID, which is stored in the token's `uid` field, doesn't exist. This might happen if the refresh token was issued for a user who has since been removed from an account. The recommended step is to verify that the `uid` for the token is valid and entered correctly.